`docker logs` output from the new tunnel client decides whether the old one is removed during a Docker Compose connect token switch for a Claude Enterprise MCP tunnel. `OLD` and `NEW` hold the two clients' container IDs, set earlier in the same shell.

```bash
sleep 5; docker logs "${NEW:?}" 2>&1 | grep "at capacity" ||
  { docker logs "$NEW" 2>&1 | grep "relay authenticated" && docker stop "$OLD" && docker rm "$OLD"; }
```

The old client is stopped and removed only if the logs contain `relay authenticated` and not `at capacity`. Rerun the command when it prints nothing. After a second empty result or `at capacity`, remove the second tunnel client.